**Q: A teammate's setup sets `ANTHROPIC_PROFILE=dev`, but I never created a `dev` profile. Will the Anthropic SDKs and `ant` quietly move on to another credential?**

Expect an error in current versions. `ANTHROPIC_PROFILE` selects a saved login profile by name, and current Anthropic SDKs treat a name that doesn't exist as an error instead of falling through. The older exceptions are the TypeScript SDK before 1.0 and the PHP SDK before 1.0, which skip the missing profile.

The `ant` CLI also fails from version 2.17.0, unless `ANTHROPIC_API_KEY` or `ANTHROPIC_AUTH_TOKEN` is set. To fix the setup, check the existing names or create the profile:

```sh
ant profile list
ant auth login --profile dev
```